**`content_block_start`, `content_block_delta` and `content_block_stop`**

These three event types transmit one content block in a Claude Messages API stream. `content_block_start` opens the block, one or more `content_block_delta` events add to it, and `content_block_stop` closes it. All three carry the block's `index`. For a text block, the start event holds an empty `text` string, and deltas of type `text_delta` supply the text in pieces.

```sse
event: content_block_start
data: {"type": "content_block_start", "index": 0, "content_block": {"type": "text", "text": ""}}

event: content_block_delta
data: {"type": "content_block_delta", "index": 0, "delta": {"type": "text_delta", "text": "Hello"}}

event: content_block_stop
data: {"type": "content_block_stop", "index": 0}
```